The Spend Limits API, available to Claude Enterprise organizations, supports a temporary raise of one member's spend cap for the length of an incident. The pattern has three stages: record the member's current cap, raise it when the incident starts, and roll it back once the incident closes. The raise should be gated on the organization's incident management system. One such gate is to require a live incident ID and to check that the member is assigned to that incident before the higher cap is written.